Contacting the Anthropic account representative is how an organization with an encryption key already in place finds out whether human access by Anthropic employees is being recorded. The presence of the key doesn't settle the question, because the recording feature might not be on. This caution concerns Access Transparency in organizations that attached a customer-managed encryption key (CMEK) at some earlier point.